**Where can I see a working example of screenshot scaling for computer use? I'd rather read code than theory.**

Look at the `computer` tool implementation in the Anthropic Computer Use Demo, part of the anthropics/claude-quickstarts repository on GitHub. It demonstrates how to scale two things from higher resolutions to the suggested resolutions: the images and the coordinates. The demo's README advises against sending screenshots above XGA/WXGA. It also says that relying on the API's image resizing gives lower model accuracy and slower performance than scaling directly in your tools.